Tool use, also called function calling, is billed on the Claude API from up to three quantities. Every request pays for all of the input tokens sent to the model, and the contents of the `tools` parameter count toward that total. Every request also pays for the output tokens that the model generates. A third item applies only to server-side tools, which run on Anthropic's infrastructure: additional usage-based pricing. Web search illustrates it, since that tool charges per search performed.